**Securing a Zoom app that cannot keep secrets**

Mobile apps and single-page apps have no way to keep a secret, which makes them public clients in OAuth terminology. Zoom apps of this kind also need protection against CSRF attacks during authorization. The `zoom-oauth` skill, shipped with the partner-built Zoom plugin in Anthropic's knowledge-work-plugins repository, answers each concern separately. CSRF protection comes from the `state` parameter, and the requirement it sets for public clients is Proof Key for Code Exchange, known as PKCE and pronounced "pixy".